**First step for a failed Claude Enterprise MCP tunnel request is "check the client's connection to Anthropic." Is that done the same way on Helm and Docker Compose?**

No, each deployment has its own method. On Helm, verify that every pod is Ready; a pod needs at least one connection to reach that state. On Docker Compose, run the `doctor` command from the troubleshooting steps for a tunnel client that never connects, then follow the case that matches its result. A passing result has a case as well, so follow it instead of skipping ahead. After this check come the TLS handshake between Anthropic and the proxy, and then the proxy's routing to your MCP server.